When one cluster goes down on opening night, a theater company still wants box-office staff to check seat holds by asking Claude. The plan is to serve its Claude Enterprise MCP tunnel from two Kubernetes clusters, and the developer has to decide where each cluster's certificates come from.

The recommended arrangement is one certificate authority (CA) of your own, shared between the clusters. A tunnel holds at most two CAs, and every install of the tunnel stack with a setup token adds one. Sharing a single CA leaves the second slot open, and that spare slot is what a later CA replacement needs.

On Helm, your own CA lives in a Secret named `tunnel-ca`, although the name changes when you replace that CA. Sharing has a consequence: revoking the CA makes requests fail immediately on any install still using it, until an Owner adds it again or you replace it.